A customer-support widget for a bike shop keeps its conversations on message threads. A reply is left unfinished with no token to resume from, and the developer is unsure whether to keep using the thread or rebuild the conversation.

With Resumable Messages, the Claude Platform beta enabled by the header `resumption-2026-10-08`, the answer depends on what the recovery changes. When a turn on a message thread has no usable resumption token, the default is a new create request containing the full conversation. The one exception is a recovery that only adds a `user` message.

That exception has a fallback. If the request adding the `user` message returns `thread_not_found`, the developer sends the full conversation in a new create request after all. The widget therefore needs the whole conversation available for either path.